**`/stakeholder-update` and the `stakeholder-comms` skill**

`/stakeholder-update` is a command in Anthropic's Product Management plugin that generates status updates of the weekly, monthly, or launch kind. Each update is tailored to its audience, such as executives, engineering, or customers, and the command pulls context from connected tools. The plugin's `stakeholder-comms` skill addresses the same area, covering update templates by audience, risk communication, and decision documentation.